`ZoomMtg.getAttendeeslist({})` and `ZoomMtg.getCurrentUser({ success })` are the two calls that the Zoom plugin's Client View example makes once a join has succeeded. The example belongs to the Zoom Meeting SDK web reference in Anthropic's knowledge-work-plugins repository, and both calls sit in the `success` callback of `ZoomMtg.join()`. The first is passed an empty object. The second is passed its own `success` callback, where the current user is found at `res.result.currentUser`.

```javascript
ZoomMtg.getAttendeeslist({});
ZoomMtg.getCurrentUser({
  success: (res) => console.log('Current user:', res.result.currentUser)
});
```